**The Claude API as inference provider: retention of model calls**

The Claude API is the default inference provider, the service that answers model calls, for self-hosted Claude Managed Agents. With this provider, the data retention agreement and settings that your organization has with Anthropic apply to the calls. If your organization has a legacy zero data retention (Legacy ZDR) arrangement, it covers them just as it covers other calls to the Messages API. One exception exists: some models have their own data retention requirement, and it applies wherever they are offered.